**Troubleshooting: a thinking block fails the prefix check and the cause isn't named**

On Claude models with preserved thinking, such as `claude-opus-5-6`, the Claude API runs a prefix check: a thinking block is valid only if the content before it matches what came before it when Claude produced it. The route to the cause depends on the evidence in hand.

*Symptom: the 400 error "The block is bound to a different conversation" arrives with no description of the change.* The comparison of requests falls to you. A known culprit is compaction: the request carries a compaction block while the messages that the block summarizes are still in the history.

*Symptom: the response's `input_transformations` array holds an entry with reason `prefix_binding_mismatch`.* This array appears when you send the beta header `thinking-binding-controls-2026-08-01`. Take the `path` of the first such entry, and compare `system`, `tools`, and the `messages` up to that point against the conversation as it stood when the block was produced. When the array lists every thinking block, examine `system` and `tools` first.

*Symptom: the comparison shows no difference.* Several changes are easy to miss. An image or document URL can serve different content than before, and an MCP server can change its tool list. A thinking block may also have been left out, moved, or put back.

*Symptom: no request logs exist to compare.* Resend the request with `thinking.block_binding.prefix_mismatch_behavior` set to `"error"`, along with the beta header. The 400 error may include a sentence that says what differs, although that sentence isn't always present.